**The `cache_control` marker in Messages API prompt caching**

A `cache_control` marker tells the Messages API where the text to be cached ends. Everything from the start of the request up to the marker is cached, which lets Claude skip rereading that text on later requests. Placement matters in a conversation that keeps growing. When the marker is set by hand on one fixed message, each later turn appends messages after it, and those newest messages fall outside the cached portion. Automatic caching, which passes `cache_control` for the whole request, solves this by moving the marker forward.